**HTTP 400 from a mistyped TRES Finance trigger**

One cause of an HTTP 400 with no report created is a GraphQL variable declared with the wrong type on a TRES Finance export trigger. Three declarations are worth checking: list filters such as `identifier_In` take `[String]`, date bounds such as `timestamp_Gte` and `timestamp_Lte` take `DateTime`, and `outputFormat` takes `ReportOutputFormat`. The rule that these types are strict is part of the `tres-report-create` skill, included in the TRES Finance plugin for Claude Code.